**How can I tell which prices were behind a model's cost figure in the TypeScript Agent SDK? We have our own pricing table configured.**

Check `costBasis` on the model's `ModelUsage` entry, the per-model statistics that result messages return. It names the price table applied to that model's latest request:

```typescript
costBasis?: 'list' | 'managed' | 'unknown';
```

A value of `list` means list price was used. `managed` means a `modelPricing` table priced the request, which is the value to look for if yours is that kind of table. `unknown` appears when the model ID matched neither one. Keep in mind that the value describes the most recent request for that model. The field is optional and requires Claude Code v2.1.246 or later.